Explaining to a new teammate why Anthropic could not quietly edit its own list of access events, a developer at a chess-coaching platform reaches for an analogy and finds none that convinces.

The mechanism itself is short enough to explain. Claude Platform's Access Transparency, available to eligible customers, uses a transparency log (in beta), a technique for making a record tamper-evident. Entries are only appended. Each time the log grows, its operator signs a checkpoint, a brief statement that commits to all entries through a Merkle tree hash. Certificate Transparency and the Go module checksum database rest on the same technique.

Whoever keeps a checkpoint can later demand proof that the current log still holds everything it covered, unchanged and in the same order. The guarantee has a condition: removing or rewriting an entry cannot go unnoticed by a verifier who kept a checkpoint covering that entry.